**Q: I'm using Claude through Google Cloud, the Anthropic managed option, and I can't work out where the project and workspace go when I add a version to a skill. And what do I authenticate with?**

Both go in the URL. For the beta Create Skill Version method on Google Cloud (Anthropic managed), the path names the project, the `global` location and the workspace, followed by `/invoke/v1/skills/$SKILL_ID/versions`. The bearer token is an access token printed by `gcloud`:

```bash
curl https://claude.googleapis.com/v1/projects/$ANTHROPIC_GOOGLE_CLOUD_PROJECT/locations/global/workspaces/$ANTHROPIC_GOOGLE_CLOUD_WORKSPACE_ID/invoke/v1/skills/$SKILL_ID/versions \
    -H 'Content-Type: multipart/form-data' \
    -H 'anthropic-version: 2026-10-21' \
    -H "Authorization: Bearer $(gcloud auth application-default print-access-token)" \
    -F 'files[]=@/path/to/file'
```

The body is multipart form-data with the skill's files in `files[]`. Those files must share one top-level directory with SKILL.md at its root.